Two agents are planned at a 3D-printing bureau. One writes quotes from uploaded part files. The other has tools that must run on the shop-floor machines driving the printers. The developer wonders whether both should live on the bureau's servers.

Claude Managed Agents (beta) runs an agent's tools in either a cloud or a self-hosted sandbox. The recommendation is cloud, unless the tools must run on infrastructure you control. The quoting agent belongs in the cloud, where Anthropic secures the sandbox, and only the printer agent calls for self-hosting.

Self-hosting shifts work to the bureau. Isolation and hardening become its responsibility, and traffic limits go in its own firewall. That firewall limits neither the web tools, which run on Anthropic's servers, nor the MCP servers the agent declares. Environment variable credentials are also unavailable with self-hosted sandboxes.